A grocery chain produces an inventory report each morning with an agent that starts on a timetable. The store dashboard assumes that the report always arrives on time. The chain now plans to move the job from hosted Claude Managed Agents to its own server.

Scheduled deployments are the Managed Agents feature behind such timed runs, and they have extra limits on a self-hosted server. There are restrictions on what a scheduled deployment can use, and its runs can be late or skipped.

Before migrating, the developer should check what the reporting agent uses against what a scheduled deployment on the self-hosted server can use, and learn when runs are late or skipped. The dashboard should also cope with a morning on which the report is delayed or absent.